In a data migration helper, a background job emitted "Copied 4 of 5 tables" and then "Migration finished" before the application had a chance to send either line to Claude. The developer's code creates one block per line.

With async tools on the Claude API, a slow custom tool call is answered with a running result and later outputs go out as late results, but each `user` message holds only one result per call. Combine the pending late outputs into a single `tool_result` block, separate the texts with a line break, and use the `status` of the newest:

```json
{
  "type": "tool_result",
  "tool_use_id": "toolu_01",
  "content": "Copied 4 of 5 tables\nMigration finished",
  "status": "completed"
}
```

Joining applies only among late outputs. A late output must never be joined to the call's first running result.